**What events does a Claude API stream send?**

*I'm new to streaming and want to branch on `event.type` in Python. What are the names I should know?*

Claude API streaming has six stream event types. Three concern the message as a whole: `message_start`, `message_delta` and `message_stop`. The other three concern content blocks, the individual pieces of a reply such as text or a tool call: `content_block_start`, `content_block_delta` and `content_block_stop`.

To watch the raw event types go by with the Python SDK, pass `stream=True` to `messages.create()`:

```python
for event in client.messages.create(
    model="claude-opus-5-6",
    max_tokens=64000,
    messages=[{"role": "user", "content": "Write a story"}],
    stream=True,
):
    print(event.type)
```